**I'm new to the Claude API and want to try the context editing beta from TypeScript. Could someone show me what the call looks like?**

Create the message through `client.beta.messages.create()` and list `context-management-2025-06-27` in `betas`. With the Anthropic TypeScript SDK (`@anthropic-ai/sdk`), the request is:

```typescript
const client = new Anthropic();
const response = await client.beta.messages.create({
  model: "claude-opus-5-6",
  max_tokens: 1024,
  messages: [{ role: "user", content: "Hello, Claude" }],
  betas: ["context-management-2025-06-27"]
});
```

Notice that the header value says "context-management" even though the feature is named context editing. The `model`, `max_tokens` and `messages` fields match those of an ordinary message request. The client takes no arguments here because the SDK reads the API key from the `ANTHROPIC_API_KEY` environment variable by default.